Grace's TypeScript script builds sample sites with the Claude Agent SDK. She capped how long it may run, and on bigger jobs it now crashes with an error containing `Reached maximum number of turns`.

This is how a single-shot `query()` call ends at its turn limit, set with `maxTurns` in TypeScript (`max_turns` in Python). If the session reaches the limit before the agent finishes, the final result message has the subtype `error_max_turns`, and checking `subtype` detects that ending. After yielding that result, `query()` raises the error she saw. Wrapping the message loop in a try block lets the script exit cleanly:

```typescript
import { query } from "@anthropic-ai/claude-agent-sdk";

try {
  for await (const message of query({
    prompt: "Create a static website with a home page and an about page",
    options: { maxTurns: 15, permissionMode: "acceptEdits" },
  })) {
    console.log(message.type);
  }
} catch (error) {
  console.log(`Session ended with an error: ${error}`);
}
```